Two unmatched requests from Claude in a Claude Tag channel can end differently. A `POST` to `status.example.com` is refused by Agent Proxy, the network layer, when an allow domain entry names that host with only its default methods; entries limited to certain paths have the same effect. A request to a host that no domain entry or credential matches is instead judged by the network access setting of the channel's environment, Claude's sandbox. The Claude Tag API behind these entries is a beta available only to Claude Enterprise organizations.